The Nevis MCP connector, which lets users work with the Nevis wealth management platform from Claude, lists five tools for clients:

```
nevis_create_client
nevis_get_client
nevis_update_client
nevis_list_clients
nevis_list_client_summaries
```

Going by their names, these create a client, get a client, update a client, list clients and list client summaries. The connector's tool list contains no tool for deleting a client, even though it has delete tools for notes, tasks and comments.